**Q: `runner did not register within ETA after max attempts`, yet my hook exits 0. How?**

Exit 0 tells the orchestrator that the workload was submitted, even when nothing was created. In a Claude Code self-hosted environment (public beta on Team and Enterprise plans), this can happen when the `spawn-runner` hook, which starts on-demand runners, finds that a workload with its chosen name already exists and returns success. A re-opened session, one whose user sent a message after the runner exited, then gets no runner. After 10 such requests in a row, the **Activity** tab moves it from **Queued** to **Failed** with that spawn error. Check whether the hook names workloads by session ID, and switch to `CLAUDE_RUNNER_ORDER_ID` if so.